**Troubleshooting: no API credits option appears for my Claude subscription**

*Symptom:* You expect monthly Claude API credits with your Claude plan, but you can't find where to claim them.

**Which plan do you have?** Only Max, Ultra, and Team qualify. Free, Pro, and Enterprise plans are excluded, and subscribers who aren't eligible see no API credits in their settings page.

**How long have you been subscribed?** A new subscriber can claim after 7 days on an eligible plan. If you joined three days ago, wait.

**Is the plan healthy?** It has to be active and in good standing.

**Did you buy through a mobile app?** Purchasing through Claude for iOS or Claude for Android doesn't disqualify an eligible plan. The claim itself happens on claude.ai in a web browser, so sign in there.

**Are you on the right page?** For Max or Ultra, the **API credits** section is under **Settings > Billing** on claude.ai. For Team, it is under **Organization settings > Billing**. There you select the Claude Console organization that will receive the credits, and linking it accepts the program terms.

**Do you hold both required roles?** Claiming a Team plan's credits takes a Primary Owner or Owner, while on Max or Ultra it takes the subscriber. The same person also needs Admin or Billing in the Console organization. A missing organization is not an obstacle, since one can be created at platform.claude.com or during the claim flow.

If every check passes and the credits still aren't shown, contact support.